A furniture maker's Python screening service throws an exception each time a designer sends Claude a product photo. The stack trace points to a call that lowercases the file name.

The service is an AI security server for Inference hooks, through which Anthropic asks a Claude Enterprise organization's endpoint to allow or deny governed requests. In the transcript, an image arrives as an `attachment` block with `file_name` and `text` set to `null`.

The general rule is that a content block field can be `null` when its value isn't known. The fields exempt from this are `type`, a `text` block's `text`, and a `tool_result` block's `content` and `is_error`. A `tool_use` block's `tool_info` is handled differently: it is left out and never `null`. Guarding the nullable fields stops the crash:

```python
if block["type"] == "attachment":
    name = (block.get("file_name") or "").lower()
    text = block.get("text") or ""
```